**Q: If a SaaS agreement's renewal terms all match our playbook, the commercial-legal review just skips the dates, right?**

Wrong, at least for the saas-msa-review skill in Anthropic's claude-for-legal repository. That skill instructs Claude to extract and record two things from a SaaS agreement regardless of whether any auto-renewal item is flagged: the exact renewal date and the notice window, meaning the number of days before renewal by which you must give notice to cancel. The reason is downstream use. Those two values feed the renewal-tracker skill, so even a contract with perfectly acceptable renewal terms gets its date and notice window captured during review.